**Section 2 Introduction of the NIH/FDA clinical trial protocol template**

Section 2, Introduction, of the NIH/FDA clinical trial protocol template takes no text directly under its heading; the content goes under its subheadings instead. Those subsections should include relevant background information and the rationale for the clinical trial, written as a brief overview of approximately 3-7 pages. Referring to the Investigator's Brochure (IB) for more detail is also appropriate, the template says. It is included in the clinical-trial-protocol skill of Anthropic's healthcare GitHub repository as `FDA-Clinical-Protocol-Template.md`.